# Developer journal: the progress pane that stayed blank

**Morning.** My Python script asks `claude-opus-5-6` to write release announcements through a `make_file` tool. I was already streaming, yet the pane showed nothing for the big `lines_of_text` parameter until it was finished. That is standard buffered streaming on the Claude API: each parameter value is held and validated before it is sent.

**Midday.** I switched the tool to fine-grained tool streaming by adding one field.

```python
import anthropic

client = anthropic.Anthropic()

with client.messages.stream(
    max_tokens=65536,
    model="claude-opus-5-6",
    tools=[{
        "name": "make_file",
        "description": "Write text to a file",
        "eager_input_streaming": True,
        "input_schema": {
            "type": "object",
            "properties": {
                "filename": {"type": "string"},
                "lines_of_text": {"type": "array"},
            },
            "required": ["filename", "lines_of_text"],
        },
    }],
    messages=[{"role": "user", "content": "Write a long announcement to news.txt."}],
) as stream:
    for event in stream:
        if event.type == "input_json":
            print(event.partial_json, end="", flush=True)
    final_message = stream.get_final_message()

inputs = [b.input for b in final_message.content if b.type == "tool_use"]
```

The loop needed no edits, since the feature uses the same Streaming messages events as standard tool use. Each `input_json` event carries one fragment in `partial_json`, and together they form the whole input. With the field on, fragments start when Claude starts the parameter, and they are typically longer with fewer mid-word breaks. The last line collects the complete input from every `tool_use` block of the final message.

**Afternoon.** The API no longer validates this input, so partial or invalid JSON is possible and I need a guarded parse. I also wrote down two rules in case `make_file` becomes a strict tool. Its block could stay open with the input cut short, so I would run it only when the stop reason is `tool_use`. I would also keep any open block out of the following request.